**Lab exercise: three edits to one Claude API call in Python**

This exercise uses the Anthropic Python SDK and Claude Opus 5.6. Make each edit in turn and compare the replies.

**Step 1: run a call with a role.** A role is a description of who Claude should be in your application. It goes in the system prompt, which the SDK takes as the `system` argument of `client.messages.create`. The user's turn travels separately in the `messages` list.

```python
import anthropic

client = anthropic.Anthropic()

message = client.messages.create(
    model="claude-opus-5-6",
    max_tokens=1024,
    system="You are a helpful coding assistant specializing in Python.",
    messages=[
        {"role": "user", "content": "How do I sort a list of dictionaries by key?"}
    ],
)

print(message.content)
```

The role here is one sentence long, and that is enough to focus the behavior and tone of Claude Opus 5.6 on the use case.

**Step 2: add a rule, then add its reason.** Imagine that the answers will be spoken aloud. Append "NEVER use ellipses" to the system prompt. Next, replace it with the more effective wording: "Your response will be read aloud by a text-to-speech engine, so never use ellipses since the text-to-speech engine will not know how to pronounce them." The motivation tells Claude more about your goal, and Claude can generalize from the explanation to give a more targeted response.

**Step 3: separate mixed content.** Change the user message so that it combines directions, background and pasted data, and give each kind its own XML tag:

```xml
<context>The list holds one dictionary per student.</context>
<input>{{STUDENT_LIST}}</input>
<instructions>Show how to sort the list by last name.</instructions>
```

Tags of this sort let Claude parse a complex prompt unambiguously, which reduces misinterpretation.